Suppose a call depends on a binary installed on your host, or on a secret that must never leave your infrastructure. A vault `environment_variable` credential, the first-class option for Claude Managed Agents cloud environments, fits neither case. It also falls short in a self-hosted sandbox, which does not yet support it, and with a client whose local format validation rejects the placeholder that stands in for the secret. Any one of these four conditions points to a custom tool executed host-side.